The `tools` factory of the Python `EnvironmentWorker` returns the runnable tools that a Claude Managed Agents (beta) self-hosted worker serves. For a wrapped Model Context Protocol (MCP) server, it combines the built-in toolset with the server's converted tools. `listed` is the result of `mcp_session.list_tools()` on the open MCP session.

```python
from anthropic.lib.tools.agent_toolset import beta_agent_toolset_20260401
from anthropic.lib.tools.mcp import async_mcp_tool

mcp_tools = [async_mcp_tool(tool, mcp_session) for tool in listed.tools]

# argument to EnvironmentWorker:
# tools=lambda env: [*beta_agent_toolset_20260401(env), *mcp_tools]
```